Priya manages a support engineering team that lives in Slack. Whenever a problem comes up, someone copies the discussion into a separate AI chat window, works on it alone, and pastes a summary back later. She wants help inside the conversation itself, and she wants IT to control what that help can touch.

Claude Tag fits. It puts Claude in an organization's Slack channels with access that admins govern, and it's available on Team and Enterprise plans. Once the organization has paired its Slack workspace with its Claude organization, a teammate types `@Claude` in a channel, describes the problem, and hands over the work. Claude replies with its results in the same thread, so nobody has to copy text between tools. An Owner or a Claude Tag admin decides which connectors, plugins, and skills Claude can use.